**Code execution as a building block for other Claude API tools**

Sandboxed code execution on the Claude API is available through the code execution tool, and it also does work inside other features. Two of them rely on it directly.

The first is programmatic tool calling, which launched in beta on November 24, 2025. It allows Claude to call tools from within code execution. The benefit appears in multi-tool workflows, where it reduces both latency and token usage. An agent that checks stock levels, shipping rates and order history through separate tools is an example of such a workflow.

The second is dynamic filtering, which web search and web fetch began supporting on February 17, 2026. Code execution filters the results before they enter the context window, so performance improves and token cost falls. Pricing changed alongside it: from that day, code execution was free when used with web search or web fetch. The free treatment is conditional on that pairing, and standalone usage has its own pricing.

A neighboring feature solves a different problem. The tool search tool, launched in beta on November 24, 2025, concerns which tools Claude has loaded: it lets Claude dynamically discover tools in a large catalog and load them on demand. Programmatic tool calling concerns how tools are called.

All of these tools shared a milestone on February 17, 2026. The code execution tool, programmatic tool calling, the tool search tool, the web search tool and the web fetch tool needed no beta header on the Claude API, and neither did tool use examples or the memory tool.